Checking a vault credential has to happen outside a `limited` cloud sandbox, because the Claude API refuses the check from inside one. Code in such a Claude Managed Agents sandbox (beta) gets a 400 beginning `Requests sent from a sandbox with restricted network access are not allowed to validate a credential.` Moving to `unrestricted` networking is not the fix, since anything in the sandbox could then leave it. The requests that trigger this message are those that validate a vault credential of type `mcp_oauth`.